**Q: What does a `/debug-zoom` answer contain?**

The `/debug-zoom` skill in the partner-built Zoom plugin for Claude specifies an output with five parts:

- Most likely failure layer
- Ranked hypotheses
- Targeted fix steps
- Verification checklist
- Relevant skill links

The failure layer is the part of the Zoom integration that appears to be broken, such as auth or a webhook. The hypotheses are the plausible causes ordered by likelihood. Fix steps address the problem, the checklist lets you confirm that the fix worked, and the skill links point to relevant skills to read next. The skill is defined in the anthropics/knowledge-work-plugins repository on GitHub.